Two datasets sit in a solar installer's warehouse: monthly Claude cost per project, and a project listing. The analyst isn't sure which columns link them.

The cost rows come from the Usage and Cost Analytics API, where grouping by project is in beta for Claude Enterprise organizations with access to project tags. Each row holds a `claude_project_id` inside `group`, for example:

```json
"claude_project_id": "claude_proj_01KGp4eZNug9ri4kE35RSppq"
```

The listing comes from the Claude Enterprise Analytics API: Get Chat Project Usage for `claude_proj_` IDs, Get Project Usage for `chan_` IDs. The join key on that side is `project_id`. Where it equals the row's `claude_project_id`, the analyst reads `project_name` for the label.

A left join is the safer choice, with the ID displayed as a fallback, because both endpoints can leave a project without a name.